The growth-pulse skill, part of Anthropic's Small Business plugin in the anthropics/knowledge-work-plugins repository, reports on whether an owner's sales and marketing are working. Its delivery step instructs Claude to produce the full pulse alongside the version given in chat, as an addition and never a replacement. The format comes from the `Output preference` value stored in the owner's `## Business context` block, following a shared style rule kept in `../../shared/artifact-style.md`. The skill says Claude should never default to a markdown file.